**The VS Code chat box and pasted text in Claude Code 2.1.280**

The chat box in Claude Code's VS Code extension received two improvements in version 2.1.280 on September 22, 2026. A paste over 800 characters, or over 2 line breaks, began to be marked so that Claude can tell it from what you typed. The release also started removing invisible Unicode formatting and tag characters. Pasted text has them removed with a notice, and anything else has them removed before it is sent.